A franchise of climbing gyms uploads a separate set of safety-briefing instructions for each location, and the developer has written code that appends a random suffix to every label to avoid clashes and trims it to 50 characters.

Neither precaution is needed when creating custom skills, the workspace-authored expertise bundles used by Claude Managed Agents (beta). The label is the `display_name` field (`displayName` in Java and PHP, `DisplayName` in C# and Go). It can be up to 255 characters long, and it does not have to be unique within the workspace, so all the gyms could use "Safety Briefing". Agents reference a custom skill by the `skill_*` ID returned at creation.

The field is also optional. When the create request leaves `display_name` out, the skill takes its display name from the `name` field in its `SKILL.md` file.